Hive inspections happen outdoors with gloves on, so users of a beekeeping advisor want the first reply quickly. The advisor runs on Claude Mythos Preview with in-depth reasoning switched on, and its developer wonders whether preloading the long colony handbook would pay off.

The answer has to be measured. Preloading is a Claude API prompt cache pre-warm using `max_tokens: 0`, and it must go out without extended thinking (`thinking.type: "enabled"`), since that pairing returns `invalid_request_error`. The pre-warm therefore differs from the real requests. Whether it still helps depends on where the model renders the thinking configuration in the prompt, and that is not documented per model. The same holds for Claude 4.6 and earlier models, the only others that accept extended thinking.

To test, send the pre-warm, then one real request within the cache's TTL, and read `cache_read_input_tokens` on that request. It shows whether the warmed cache was read.